**Q: When I build the Claude Agent SDK for Python locally, how do I control the version numbers? I want to pin the Claude Code CLI that goes inside, and I'm not sure whether that is the same setting as the build's own version.**

They are two separate flags on the build script, `scripts/build_wheel.py`. Pass `--version` to build with a specific version, and pass `--cli-version` to choose which Claude Code CLI version is bundled in the wheel:

```bash
# Build with a specific version
python scripts/build_wheel.py --version 0.1.4

# Build with a specific Claude Code CLI version
python scripts/build_wheel.py --cli-version 2.0.0
```

For pinning the CLI, `--cli-version` is the one you need. The numbers `0.1.4` and `2.0.0` are examples, so substitute your own.